**Moving a Linear issue to "In Progress" or "Done"**

*Q: To close out a ticket through Linear's API, I figured I'd set the status to the string "Done". Is that how it works?*

Not by name. In the Linear GraphQL API, statuses such as "In Progress" and "Done" are workflow states, and an issue is moved by setting `stateId` to the workflow state's UUID. The linear-api skill's reference in anthropics/claude-tag-plugins says to look that UUID up per team, using this query shape:

```graphql
team { states { nodes { id name type } } }
```

Find the node whose `name` is the state you want, take its `id`, and pass it as `stateId` in `issueUpdate(id, input)`.